**Q: Adding a second MCP server. We already set up workload authorization grants for the first, so is the operator work finished?**

Repeat it. On self-hosted Claude Managed Agents, the server's operator does the setup for workload authorization grants (beta) once for each MCP server. Follow this order:

1. Have the owners of the authorization server and the MCP server set up their servers to accept grants.
2. Check that the standard steps fit your server.
3. In the settings file, allow the hosts and list the authorization server.
4. Check all host entries.
5. Restart your servers.

Before step 3, both owners from step 1 must confirm that no port needed for grants has a service that trusts requests from your network. Stop if either can't.